A security analyst at a logistics firm remembered hearing, when Claude Security launched in public beta, that outside companies were building security tools on Anthropic's model. Months of vendor emails later, she wanted to know whether any of it had shipped.

Anthropic answered that question on May 21, 2026, in an article titled "How our partners are putting Opus to work for cybersecurity." It recalled that the public beta launch of Claude Security had come with a set of technology and services partners building on Claude Opus, and it reported that several of those offerings were now live. The article described offerings from Wiz, Palo Alto Networks, CrowdStrike, Accenture, TrendAI, Deloitte and PwC, and gave early results that some of those partners reported, both internally and in customer environments.